**Assembling the final turn in Resumable Messages**

In Resumable Messages, the Claude API beta for continuing paused responses, the finished assistant turn consists of the complete blocks from each response. Take a turn that needs two requests. The first response completes a `thinking` block and pauses inside a `text` block. The second response delivers that `text` block whole. The final turn pairs the `thinking` block from response 1 with the `text` block from response 2.